An open question in an intent.md request file can be handled in two acceptable ways: the spec answers it or carries it forward. In one worked example, an insurer's question about access for third-party loss adjusters is marked "Not answered. Carried forward as concern 1." Confirming this treatment, along with confirming that the stated problem is actually solved, is what the product owner does when reviewing a Claude-written spec.md under Claude Academy's AI-native SDLC playbook.